**`To continue:` and `Admins:` lines in Claude Code's provider refusal**

`To continue:` and `Admins:` are labels inside the message Claude Code prints when the managed `allowedProviders` list, which sets the API providers an organization permits, refuses a session. The steps under `To continue:` are what a user follows to recover. Lines beginning with `Admins:` address whoever administers the settings, and they name the entry to add or the value to pin.